**Four settings that carry a long-running search agent**

An agentic search task asks a model to answer a question through many rounds of searching, reading and cross-referencing. The Claude Cookbook notebook "Reproduce Claude's agentic search benchmark scores in the Messages API", published June 25, 2026, builds a Python harness for such tasks with `anthropic >= 0.111.0` and `claude-sonnet-5-5` as the model under test. It states that running its configuration over the full DeepSearchQA-900 and BrowseComp-1266 question sets reproduces the scores published in Claude's model cards. Four design choices support that result.

*Programmatic tool calling.* The `web_search` and `web_fetch` server tools are called from code that runs in the `code_execution` tool. The purpose is to keep 50+ page fetches from flooding the context window.

*Effort and thinking controls.* The request tells Claude how hard to work through `effort` and `task_budget`, and how to think through `adaptive` thinking.

*Compaction that keeps the question.* Server-side compaction condenses earlier history during a long run. The harness restates the original question in the compaction prompt so that the agent survives this step. When compaction happens frequently, this restatement is the single biggest lever.

*Correct round-tripping of paused turns.* A response whose `stop_reason` is `pause_turn` is a checkpoint after a batch of in-sandbox tool calls, and the loop has to call the API again. Before doing so, the harness carries the code-execution container forward to the next request and drops the message history that precedes the last compaction.

Parameters like these do not matter for short conversations. They become load-bearing once an agent runs 30+ tool calls across hundreds of thousands of tokens, and harness configuration is a common reason that third-party evaluations come in below the published numbers.